After each code review, Lena copies her colleagues' comments out of the browser and pastes them into Claude Code one by one. Then she opens the follow-up pull request by hand.

The comments live in another system, and when such a system has a command-line interface (CLI), that is usually the easiest way for Claude Code to reach it. Once `gh` is installed and signed in on Lena's machine, Claude reads review comments and opens pull requests with no explanation needed from her.

The same approach covers other outside systems, like an issue tracker or an error dashboard, provided they have a CLI. If Lena's company uses a tool that Claude hasn't encountered before, she doesn't have to write instructions for it. Telling Claude to look at the tool's `--help` output is enough.